Scans in a trial are judged against stated criteria, and the options named are RECIST v1.1, modified RECIST and WHO criteria. A protocol also records which modality is used, which anatomy is covered, and acquisition details such as contrast and slice thickness. Storage is in PACS using DICOM format, and central review serves as quality control when it applies. Claude fills in these items under Imaging in Section 8.2 when it follows the clinical-trial-protocol skill from Anthropic's life-sciences repository.